**What `"memory_store_deleted"` signals**

A JSON body whose `type` field reads `"memory_store_deleted"` tells a Claude API client on Amazon Bedrock that a memory store has been removed, which can't be undone. Alongside `type`, the body carries two more fields, `id` and `memory_store_id`. This is the successful, HTTP 200 reply of the beta Delete a Memory Store endpoint, reached with `DELETE /anthropic/v1/memory_stores/{memory_store_id}`.